**We're cleaning up after a leak on a research preview MCP tunnel in Claude Enterprise. The page shows a Beta token and our install runs a release older than 3.0.0. Can we audit the certificates ourselves and revoke whatever looks wrong?**

Hold off on revoking. When a research preview tunnel's page shows a **Beta token** or says "Use connect tokens for this tunnel", and the leak response requires you to check a tunnel on a release before 3.0.0, ask your Anthropic account team for the check. Until then, don't revoke any certificate.

A mistaken revocation has an immediate cost. Once a certificate authority (CA) is revoked, requests fail right away on every install that still relies on it, and they keep failing until an Owner adds the CA again or you replace it.